**From requirements to configuration: a documentation-writing agent**

A product team wrote four requirements for an agent that edits files and searches the web through the Claude API. Each one maps onto tool result clearing (`clear_tool_uses_20250919`), a beta context editing strategy that needs the header `context-management-2025-06-27`.

| Requirement | Setting |
| --- | --- |
| Old tool output starts to go once the prompt passes 30,000 input tokens | `"trigger": {"type": "input_tokens", "value": 30000}` |
| Three tool uses remain after a clearing | `"keep": {"type": "tool_uses", "value": 3}` |
| A clearing removes no fewer than 5,000 tokens | `"clear_at_least": {"type": "input_tokens", "value": 5000}` |
| Web search is left out of clearing | `"exclude_tools": ["web_search"]` |

Assembled as the Python value for the `context_management` argument, the settings read:

```python
context_management = {
    "edits": [
        {
            "type": "clear_tool_uses_20250919",
            "trigger": {"type": "input_tokens", "value": 30000},
            "keep": {"type": "tool_uses", "value": 3},
            "clear_at_least": {"type": "input_tokens", "value": 5000},
            "exclude_tools": ["web_search"],
        }
    ]
}
```

Three of the fields are objects with `type` and `value` keys, while `exclude_tools` is a list of tool names. The `clear_at_least` field is optional. None of these options clears an async tool call answered with `status: "running"`, or that call's results.

A fifth requirement arrived later: the app's transcript view must show every tool result, including cleared ones. It needed no setting. The API applies its edits before the prompt reaches Claude, and the application holds the full, unedited history without syncing it to the edited version. The team also asked about changing models, and context editing is available on all supported Claude models.